Every failed Claude call in Deshawn's billing-assistant backend goes through a function that searches the error's text for keywords to guess what went wrong. He would also like organized information about how a response stopped.

Two consecutive releases of the Anthropic TypeScript SDK (anthropic-sdk-typescript) address these wishes. Version 0.81.0, dated 2026-03-31, added a `.type` field to `APIError` for identifying the kind of error. Deshawn can branch on that field instead of matching text. Version 0.82.0, dated 2026-04-01, added structured `stop_details` to message responses.

The two live in different places: `.type` is on the `APIError`, and `stop_details` is on the message response. Upgrading to 0.82.0 or later gives his backend both, whereas 0.81.0 provides only the `.type` field.